`generate_video_sdk_jwt` is the Python function that the Zoom plugin's Session Join Pattern guide uses to create a Zoom Video SDK JWT. It takes `sdk_key`, `sdk_secret`, `session_name`, `role_type=1`, `session_key=""` and `user_identity=""`. The last two are optional claims, added to the payload only when non-empty, and the token is signed with HS256:

```python
if session_key:
    payload["session_key"] = session_key
if user_identity:
    payload["user_identity"] = user_identity

token = jwt.encode(payload, sdk_secret, algorithm="HS256")
return token
```